**Outputs in Claude Code on the web, version 2.1.336**

Outputs in Claude Code on the web was improved in version 2.1.336 (December 3, 2026). It gained a Show earlier files button, which looks for older files in long cloud sessions and long Remote Control sessions. The ordering changed as well: published artifacts were placed above files.